A developer working through Anthropic's Deal Desk workshop opens the seed folder and finds a short note about a robotics company purchase that never closed. She wonders whether it describes a real transaction and what the app does with it.

The note is `production-ready-agent/seed/memories/brightline.md` in the GitHub repository anthropics/cwc-workshops. It is a seed memory entry for Deal Desk, a Claude Managed Agents workshop sample, and it is invented: the workshop's README states that "All companies and financials are fictitious." Headed "Brightline Motion - WALKED (2025)", the entry records a made-up prior deal that the acquirer walked away from. It is there because Deal Desk's coordinator agent, which delegates to four research sub-agents, reads prior-deal lessons from a memory store, and the Brightline entry is one of those lessons.